Aisha teaches a programming course and uses the Claude Code VS Code extension. Speaking her prompts works when she opens a folder on her laptop, yet it is unavailable when she opens the course project in a Codespace.

This is expected behavior. The extension supports voice dictation, which transcribes speech into a prompt, with the same claude.ai account requirement as the Claude Code CLI. It is not available in VS Code Remote sessions, a group that includes SSH, Dev Containers, and Codespaces. In those sessions the microphone is on the local machine while the extension runs on the remote host.

For demonstrations where she wants to talk, Aisha opens the project in a local VS Code window, authenticated with her claude.ai account. In the Codespace she types.